A technical writer at a tooling company is drafting an internal guide on how Model Context Protocol (MCP) extensions mature. She has found SEP-3392, "Extension Lifecycle", and wants to quote it as the current rule.

SEP-3392 is a Process-type MCP proposal that Peter Alexander created on 2026-09-25 (PR #3392), and it reached Final status. A Final SEP is preserved as a historical record of the design as it was accepted. Changes made to the protocol after finalization are not reflected in it.

She can cite SEP-3392 to explain what was decided and why. For the requirements her engineers must follow, she should check the current MCP specification and its changelog, which are authoritative.